**I figured asking Claude for sources was cosmetic, something to make reports look more serious. Does it do anything real?**

It does. Having Claude cite quotes and sources for each claim is a basic technique for reducing hallucinations, which are statements that are factually incorrect or inconsistent with the supplied context. It also makes the response auditable: a reviewer can take any claim and check it against the quote or source attached to it.

Ask for this per claim, not once for the whole answer. One way to phrase it:

```text
For each claim in your answer, cite the quote and the source document that support it.
```

Citations cut down on hallucinations without ending them, so critical information should still be validated, particularly ahead of high-stakes decisions.